**Session token lifetime**

A session token is the credential handed to a sandbox for its session in Claude Managed Agents self-hosted sandboxes on Kubernetes, where each session gets one gVisor pod. The token has a limited life. If it expires while the sandbox is still running the session, the server drops that sandbox. This is a known gap of the Kubernetes recipe, and after such a drop the session's next message queues new work.